Because the target account is already known when a logged-in user attaches their Claude identity, no search by email address takes place. Your back end saves the `sub` from the ID token on that account, unless the same `sub` is held by another account, in which case the user gets an error. Either outcome ends with cleanup that prevents reuse: remove the account ID, `state`, `nonce`, and code verifier that your server saved when the form arrived. This is the modified Step 5 for adding the Sign in with Claude beta to an existing, logged-in account.